Every agent at a ski resort shares one long-lived password to reach the lift-status tool server, and the platform team wants each agent to get its own short-lived access. The agents run in a self-hosted Claude Managed Agents deployment, so workload authorization grants fit. The deployment signs a grant and trades it at an OAuth authorization server for an access token, which it then uses to call the MCP server that offers the tools.

Two people have setup to do. The authorization server's administrator trusts the deployment's issuer URL and key set, checks every grant, and issues short-lived bearer tokens. The MCP server's owner serves RFC 9728 metadata naming that authorization server and verifies or introspects each token before acting. An authorization server that can't make every grant check must not accept grants; Keycloak, which has its own setup guide, is the one exception.